Training material for new hires is the goal at an accounting software company: a developer wants to turn strong Claude Code and Cowork sessions into annotated walkthroughs that show Claude's reasoning, the available tools, and everything that happened on the laptop.

Session transcripts from the Claude Compliance API supply part of that, namely user prompts, assistant responses, and tool calls with their results. The limits are these:

- No transcript, local (on a user's machine) or remote (in the cloud), includes thinking blocks or tool definitions.
- Sessions for which zero data retention is in effect are excluded.
- Local sessions are captured only as their requests reach the Claude API, so on-device activity that never reaches the API is absent.

A local transcript therefore shows what Claude was asked to do and what it returned. The walkthrough authors must add reasoning, tool descriptions, and device-side steps themselves.